**How to submit a message batch in Go and wait for it**

This procedure uses the Anthropic Go SDK to send requests to the Claude Message Batches API, which processes Messages API requests asynchronously. It assumes an SDK `client` and a context `ctx`.

First, build the batch. Each entry has a `CustomID`, the label that identifies its result later, and a `Params` value. Note the type of `Params`: it is `anthropic.MessageBatchNewParamsRequestParams`. It shares most fields with `anthropic.MessageNewParams`, but it is a separate type.

```go
batch, err := client.Messages.Batches.New(ctx, anthropic.MessageBatchNewParams{
    Requests: []anthropic.MessageBatchNewParamsRequest{
        {
            CustomID: "request-1",
            Params: anthropic.MessageBatchNewParamsRequestParams{
                Model:     "claude-opus-5-6",
                MaxTokens: 16000,
                Messages: []anthropic.MessageParam{
                    anthropic.NewUserMessage(anthropic.NewTextBlock("Summarize climate change impacts")),
                },
            },
        },
    },
})
if err != nil {
    log.Fatal(err)
}
fmt.Println(batch.ID, batch.ProcessingStatus)
```

The call returns a batch object, which carries `ID` and `ProcessingStatus`. The model's answers are retrieved separately after processing ends.

Second, poll until the status is `anthropic.MessageBatchProcessingStatusEnded`. `Get` requires a params struct after the batch ID, so pass an empty `anthropic.MessageBatchGetParams{}`.

```go
for {
    batch, err = client.Messages.Batches.Get(ctx, batch.ID, anthropic.MessageBatchGetParams{})
    if err != nil {
        log.Fatal(err)
    }
    if batch.ProcessingStatus == anthropic.MessageBatchProcessingStatusEnded {
        break
    }
    fmt.Println("processing:", batch.RequestCounts.Processing)
    time.Sleep(60 * time.Second)
}
```

Each pass that finds the batch unfinished prints `batch.RequestCounts.Processing`, the number of requests still being worked on, and then sleeps for 60 seconds before asking again.